Server-side fallback, the feature controlled by the `fallbacks` parameter, is among the features that Claude in Amazon Bedrock does not support on the `bedrock-mantle` endpoint. The replacement is the client-side fallback pattern. Developers who send Messages API requests to `bedrock-mantle` should use that pattern in place of the `fallbacks` parameter.